### Is `type` required on a toolset config entry?

**Asked:** Some examples for Claude Managed Agents put both `name` and `type` in a `configs` entry, others only `name`. I'm writing C#. Which is correct?

**Answered:** Both are. In Claude Managed Agents (beta), each entry in the `configs` array of `agent_toolset_20260401` is identified by `name`, whose value is the built-in tool's name, such as `grep`. The `type` field is optional, and when present it carries the same value as `name`. These two JSON entries are both valid:

```json
{ "name": "grep", "enabled": false }
```

```json
{ "name": "grep", "type": "grep", "enabled": false }
```

For your C# code, the fields are capitalized: `Configs`, `Name` and `Type`. The Go SDK spells them that way as well.